**`client.organization.plugins`: create, retrieve and update**

`client.organization.plugins` is where the Anthropic TypeScript SDK manages an organization's plugins. Three of its methods return a `Plugin` object. `create({ ...params })` sends POST /v1/organizations/plugins. `retrieve(pluginID, { ...params })` sends GET /v1/organizations/plugins/{plugin_id}. `update(pluginID, { ...params })` sends POST /v1/organizations/plugins/{plugin_id}, the same path as the retrieve call but with the POST verb.

```ts
await client.organization.plugins.create({ ...params });             // Plugin
await client.organization.plugins.retrieve(pluginID, { ...params }); // Plugin
await client.organization.plugins.update(pluginID, { ...params });   // Plugin
```